*Someone told me Section claims fewer than one in ten workers are really good with AI. Did they say that?*

Yes. Taylor Malmsheimer, COO of the AI workforce transformation company Section, made that point in Anthropic's case study. Her words were: "AI is crashing into the workforce, but the workforce isn't ready. According to our data, less than 10% of workers are AI-proficient." The figure is Section's own data, so it should be attributed to the company. It describes the gap that Section's business addresses, since the company upskills workforces on AI and helps clients plan their AI transformation.